**Q: I'm writing a parser for Datadog monitor JSON. Which values should I expect for a monitor's kind and for its current status?**

Those are the `type` and `overall_state` fields. The `datadog-api` skill's endpoint reference, in the datadog plugin of Anthropic's claude-tag-plugins repository, lists thirteen `type` values: `metric alert`, `query alert`, `service check`, `log alert`, `trace-analytics alert`, `slo alert`, `event-v2 alert`, `composite`, `process alert`, `rum alert`, `ci-pipelines alert`, `audit alert` and `database-monitoring alert`.

For `overall_state` it lists seven values: `OK`, `Alert`, `Warn`, `No Data`, `Skipped`, `Unknown` and `Ignored`. The `type` values are all lowercase, while the `overall_state` values are capitalized, and `No Data` contains a space.